**Q: I work in marketing and don't code. Is there any point in me looking at writing agent skills?**

Andrew Qu, Vercel's Chief of Software and the builder of the skills.sh registry, says some of the most popular skills on skills.sh are written by non-developers, which he called the most surprising thing about what people are building. In his words, "Skills have opened up the door for non-technical people with a background in a specific field to contribute to the AI ecosystem." One of his examples is a marketer who had never written code before using Claude Code, then wrote a skill covering SEO, audits and backlinks. At the time of Qu's interview with Anthropic, that marketer had a couple of skills in the skills.sh top 100.